`client.beta.sessions.retrieve(session.id)` anchors the TypeScript workaround for the post-idle status-write race in Claude Managed Agents, the lag between the `session.status_idle` event and the queryable status. The loop makes up to 10 attempts, 200 ms apart, and stops once the status leaves `running`.

```ts
let s
for (let i = 0; i < 10; i++) {
  s = await client.beta.sessions.retrieve(session.id)
  if (s.status !== 'running') break
  await new Promise(r => setTimeout(r, 200))
}
if (s?.status !== 'running') {
  await client.beta.sessions.archive(session.id)
}
```

A session still running after about 2 seconds is not archived; let it settle or escalate. This status check is not enough while a workflow run is open.